**I mix up where to look for these two: 404 and 413 on the Claude API. Body or URL?**

For a 404 `not_found_error`, examine the URL. The requested resource wasn't found, so check the endpoint path and every resource ID that appears in the request URL.

For a 413 `request_too_large`, examine the size. The request holds more bytes than the endpoint accepts, and the maximum varies by endpoint. On the first-party Claude API, the Messages API and the Token Counting API allow 128 MB, the Batch API allows 256 MB, and the Files API allows 500 MB. Cloudflare returns that 413 before the request reaches the API servers. Those figures are for the first-party API only, so look up limits separately for other platforms.